Five minutes, then 20 minutes, then 60 minutes: these are the gaps before each of the three redelivery attempts that Zoom makes on its own when a webhook fails. The 5 minutes count from the initial failure, the 20 minutes from the first retry, and the 60 minutes from the second retry. The Zoom plugin's `webhook-server.md` example in anthropics/knowledge-work-plugins states this exponential backoff schedule under the heading "Webhook Retry Policy".